Listings on a vacation rental site are drafted by an assistant that gets launched from three places. The internal sandbox should always use the newest instructions, the public site should stay on a tested setup, and an experiments page needs a tweak for a single run.

One agent in Claude Managed Agents covers all three, since the required `agent` field of a session create request accepts three forms. A plain ID string resolves to the agent's latest version. A `type: "agent"` object pins a version. A `type: "agent_with_overrides"` object, where `version` is optional, changes `model`, `system`, `tools`, `mcp_servers` or `skills` for that session only.

```ts
// TypeScript: values for `agent` in client.beta.sessions.create()
const latest = "agent_abc123";
const pinned = { type: "agent", id: agent.id, version: agent.version };
const tweaked = {
  type: "agent_with_overrides",
  id: agent.id,
  system: "Write listings in two sentences.",
};
```

Each request also requires `environment_id`.